**No SDK helper in my stack, just raw stream events from the Claude Messages API. Recipe for rebuilding tool arguments?**

It takes one string and three event handlers:

1. When `content_block_start` arrives with `type: "tool_use"`, start an empty buffer: `input_json = ""`.
2. Each time a `content_block_delta` has `type: "input_json_delta"`, add its fragment: `input_json += event.delta.partial_json`.
3. Once `content_block_stop` arrives, parse the buffer.

Wrap the third step in error handling. If the tool sets `eager_input_streaming` to `true` (fine-grained tool streaming), the server doesn't validate the fragments, so the buffer may not hold valid JSON. A response that stops at `max_tokens` can also leave a parameter unfinished. The same three steps work for tools with and without that field, and the `input: {}` in the start event is a placeholder that contributes nothing to the buffer.